Flat tires and worn brake pads give an e-bike shop's diagnostic bot no trouble on a lower-cost Claude model. Intermittent motor faults do: the bot circles between two causes and never picks one. The shop's developer considers moving every conversation to a pricier model.

The advisor strategy on the Claude Platform targets this pattern. It adds a second model that the working model can consult, and it is worth trying when the lower-cost model stalls only on hard decisions. An advisor can help only when the working model actually consults it.

Two measurements come before adoption. First, the developer prices the advisor's model running the whole job alone at low effort, which gives the figure that the two-model design has to be compared with. Second, he measures the consult rate, meaning how often the working model asks for advice on real repair cases.